**Anthropic brand fonts?**

Poppins for headings and Lora for body text, according to the brand-guidelines skill in Anthropic's anthropics/skills GitHub repository, which applies the company's official colors and typography to artifacts. Each typeface is paired with a fallback, meaning a substitute used when the preferred font is unavailable. For headings the fallback is Arial, and for body text it is Georgia. The skill therefore gives two pairings: Poppins backed by Arial for headings, and Lora backed by Georgia for running text.